An organization that wants to use a model that might not be generally available, or that wants to join a verification program such as the Cyber Verification Program, has to apply to Anthropic. The place to do this is Anthropic's Verification Portal. It shows the programs available to that organization and accepts applications for them. Approval is needed before anything can be enabled for workspaces in the Claude Console.